If a reservation tool crashes because `passengers` arrived as the word `"two"` or as the quoted digit `"2"`, the cause is an input with an incompatible type. A required field that never arrived causes the same kind of runtime failure. Both are possible for Claude API tools defined in non-strict mode. Getting the integer form, `passengers: 2`, in responses that stop with `tool_use` is what strict tool use provides once the definition includes `strict: true`.